A marketing manager at a software company has one long demo request form that is awkward on phones and brings in many leads that sales never pursues. She wonders whether to split it into steps and how to tell if a change helps. The Form Design & Copy plugin from Automations.app, available in the Claude plugin marketplace, lists four capabilities that cover her questions. It creates responsive HTML form previews, so she can look at a layout that adapts to screen size. It designs multi-step flows, which break a form into stages. It improves mobile accessibility. It also plans A/B tests, comparisons of two versions of a form, with the stated aim of getting more qualified leads. She could preview a multi-step version and then plan a test of it against the current form.